# How to connect GitHub for Claude Code cloud sessions from a terminal

A cloud session runs Claude Code on cloud infrastructure and works on a clone of a GitHub repository. Cloud sessions are available on Pro, Max, Ultra, and Team plans, and for Enterprise users with a seat that includes Claude Code. If you already use the GitHub CLI (`gh`), you can make the GitHub connection with the `/web-setup` command instead of the browser. You need the Claude Code CLI, and on Team and Enterprise plans the command is available only after an Owner turns on Quick setup.

1. In your shell, authenticate the GitHub CLI, unless that is already done:

   ```bash
   gh auth login
   ```

2. In the Claude Code CLI, run `/login` and sign in with a claude.ai account. Skip this if you are signed in with one already. An API key doesn't count. Run `/status` and check that the **Login method** row shows a claude.ai account.

3. Run the setup command and confirm the prompt, which sends your `gh` token to your Claude account:

   ```text
   /web-setup
   ```

Success looks like this: Claude Code prints `Connected as <your-github-username>` and opens claude.ai/code in your browser. One case differs. When the saved `gh` token renews every few hours, Claude Code v2.1.349 or later shows no prompt and opens a page where you connect GitHub.

A cloud environment is the saved configuration for a session's network access and startup behavior. If you have none, `/web-setup` tries to create **Default** after sending the token, with **Limited** network access and no setup script. Open the environment selector to confirm that it exists, edit it, or add environment variables. From then on, `claude --cloud` starts cloud sessions from the terminal and `/schedule` sets up recurring tasks.